A session list taken just before a deletion is not a list of what will be deleted. After a classic claude.ai project is upgraded to the new projects experience, the Compliance API includes its pre-upgrade sessions under the new project, up to the moment of the delete. Those older sessions can survive that delete anyway. Claude Enterprise organizations should read the listing with this in mind before calling Delete project on an upgraded project.